A moving company estimates truck size with Claude from room photos, typed inventories and building links. The developer writing its eval export invented type labels like "photo" and "link" and tags every input by hand.

For a hillclimb report, the labels come from a fixed list. The hillclimb state schema v2, which defines the `state.json` an adapter passes to the `report.html` renderer, describes each input as an `Attachment` whose `kind` takes one of nine values: `image`, `svg`, `html`, `pdf`, `json`, `text`, `code`, `file` or `url`. A "photo" is an `image` and a "link" is a `url`. The hand-tagging is also optional, because an omitted `kind` is inferred from `ref`. Both entries here are valid:

```json
[
  { "ref": "inputs/living_room.jpg" },
  { "kind": "text", "ref": "inputs/inventory.txt" }
]
```